`/oauth/callback` is the Claude apps gateway's redirect URI path for the identity provider (IdP). It shows "Sign-in could not be completed" when the email domain is rejected, when id_token validation fails, or when `email_verified` is explicitly `false`. Check `allowed_email_domains` and confirm that the IdP returns a verified `email` claim. The gateway always rejects `email_verified: false` and has no override, so fix verification at the IdP. If the IdP emits email under a different claim name, set `oidc.email_claim`.